A QA specialist doubts that cloud setup written by an agent can be checked before anything is deployed. The Canopy build plan, `prompts/canopy/BUILD_PLAN.md` in Anthropic's archived repository anthropics/riv2025-long-horizon-coding-agent-demo, makes such checks mandatory and places them in `infrastructure/test/`.

Two kinds of AWS CDK tests are required. A snapshot test confirms that `cdk synth` output matches a known-good template. Assertion tests verify specific properties: the DynamoDB table's key schema and GSIs (global secondary indexes), the Lambda runtime, memory and timeout settings, the CORS configuration of API Gateway, and least-privilege IAM roles.

The plan gives one command to run the tests:

```bash
cd infrastructure && npm test
```

A second command validates synthesis:

```bash
cd infrastructure && npx cdk synth
```